**Why not to open the MCP Inspector at `http://[::1]`**

Four kinds of address suit the MCP Inspector web client when its Apps tab is in use: `localhost`, `127.0.0.1`, a hostname, and a LAN IPv4 address. The IPv6 loopback written as a bare `http://[::1]:...` is the form to avoid. Content Security Policy (CSP) does not accept an IPv6 literal in brackets as a host-source, and that matters here because the sandboxed frame that shows an MCP App (a tool with UI) is gated by a CSP directive named `frame-ancestors`.